Devon is building a dashboard that shows a card each time Claude delegates work to another agent in his Python application. He needs to know which values he can count on and which may be empty.

Delegation goes through Claude Code's built-in `Agent` tool, whose input appears in Python Agent SDK messages. Two fields are plain strings: `description`, a short 3-5 word description of the task, and `prompt`, the task for the agent to perform. The first makes a good card title.

Among the nullable fields are these:

```python
{
    "subagent_type": str | None,       # type of specialized agent to use
    "name": str | None,                # name for the spawned agent
    "run_in_background": bool | None,
    "isolation": "worktree" | "remote" | None,
}
```

`isolation` is the isolation mode for the agent's changes. The SDK doesn't export this schema as a type, so Devon handles the input as a dict.